Linear, a product development system powered by Claude, lets teams "move from issue to implementation," as its Claude Marketplace listing puts it. The listing names two parts to this capability. A team can start coding work on issues that are well defined, and it can then review the changes that result from that work.